Sofia, a freelance consultant wiring a client's GitLab pipeline to Google Cloud, has been handed a long identity provider string that begins with `//iam.googleapis.com/`. She can't tell whether to paste all of it into the project's settings.

She is configuring Claude Code GitLab CI/CD (beta, maintained by GitLab) on Google Cloud's Agent Platform, where jobs impersonate a service account through Workload Identity Federation. The prefix must go. `GCP_WORKLOAD_IDENTITY_PROVIDER` takes the provider resource name without `//iam.googleapis.com/`, such as:

```text
projects/123456789/locations/global/workloadIdentityPools/my-pool/providers/my-provider
```

Two more CI/CD variables sit beside it: `GCP_SERVICE_ACCOUNT` contains the service account email, and `GCP_PROJECT_ID` contains the Google Cloud project ID. The Agent Platform job example also requires `CLOUD_ML_REGION`, the Agent Platform region, for example `us-east5`.